`/fork` in Claude Code copies a conversation into a new background session, and v2.1.216 shortened its confirmation to one line. That line showed the copy's state, the name of its row in agent view (the research-preview `claude agents` screen), and its session ID for `claude attach`. It ended with `runs in the origin tree` or `edits this checkout` only when the copy runs in the main working tree or edits the checkout you have open. The inherited permission mode was no longer restated. Clicking the name backgrounded the current session and opened agent view in the copy's session. Earlier confirmations spanned several lines and had no clickable name.